For application access control in ZPA (private access), an administrator can add an access policy rule that uses v2 conditions. Creating and managing policies is part of what the Zscaler plugin for Claude is for, and it provides a slash command that creates this type of ZPA rule. That command is `/create-access-rule`.